**How do I run a bare `async for` snippet from the Python Agent SDK?**

*I'm a beginner and copied a couple of lines starting with `async for message in query(...)` into a file. It won't run by itself. What's missing?*

Fragments that use `async for` or `async with` need a wrapper. Put the body inside `async def main(): ...`, then start it with `asyncio.run(main())`. Here is a complete Python Agent SDK program:

```python
import asyncio
from claude_agent_sdk import query, ClaudeAgentOptions


async def main():
    options = ClaudeAgentOptions(
        system_prompt="You are an expert Python developer",
        permission_mode="acceptEdits",
    )

    async for message in query(prompt="Create a Python web server", options=options):
        print(message)


asyncio.run(main())
```

Inside `main()`, `ClaudeAgentOptions` sets a system prompt and the `acceptEdits` permission mode, and the loop prints every message that `query()` yields.